An identity engineer named Tomás is preparing his company for Specialized Access in Anthropic's Cyber Verification Program. Three researchers have company email addresses, but their logins were created by hand and never pass through the central sign-in system. He wonders whether the company domain alone is enough.

For Specialized Access it is not. Approved Users, meaning the people approved under the grant, must sign in with identities on the customer's own domain that are federated through the customer's single sign-on. Personal accounts, webmail accounts, and non-federated accounts are all disallowed, so Tomás must move the three logins behind single sign-on.

The account rule for Red Team Access, another level of the same program, is narrower: it requires accounts on the customer's domain and bans personal and webmail accounts, but it does not list single sign-on.